At a design-tools startup, nearly every task in the web app also involves a shared components repository. Each morning the engineers grant Claude Code access to that second folder, and about once a week somebody forgets and wonders why Claude isn't working with the components.

Sofia, the tech lead, can make the access standing. Claude Code accepts an `"additionalDirectories"` entry in `settings.json`, and the folders named there are always included. It serves the same purpose as the `--add-dir` flag and the `/add-dir` command, which give Claude access and permissions to additional folders, but nobody has to remember to type it. Sofia adds `"additionalDirectories"` to the team's `settings.json` for the components repository. She then checks the file into git, which the Claude Code team recommends so that a customization benefits everyone on the team.